Hosting the sandbox yourself changes where Managed Agents tool spans originate. Because your sandbox executes the tools, the API is not the source of their OpenTelemetry spans; the Anthropic SDK is. The part of the SDK responsible is the environment worker, which traces the tools it runs in the Python, TypeScript, and Go SDKs. When that worker sends back a tool result, the API span for the request nests under the worker's SDK span.